**What does the TypeScript call for a rubric-graded Managed Agents task look like?**

Claude Managed Agents calls this an outcome: a deliverable that the harness grades against your rubric on each iteration while the agent revises. Send it as a `user.define_outcome` event through `client.beta.sessions.events.send`, passing the ID of an existing session:

```typescript
const STARTER_RUBRIC = `# Report rubric - starter, tune the criteria
- Output is a single \`report.md\` in /mnt/session/outputs/
- Every claim cites a source URL
`;

await client.beta.sessions.events.send(session.id, {
  events: [
    {
      type: "user.define_outcome",
      description: "Write a competitor-pricing report as report.md",
      rubric: { type: "text", content: STARTER_RUBRIC },
      max_iterations: 5,
    },
  ],
});
```

The `description` says what to produce. The `rubric` object has `type: "text"` and holds the criteria in `content`. The `max_iterations` value is optional and set to 5 here. Send this event in place of a kickoff `user.message`.